**Provider setup for Claude Tag: key and organization**

Anthropic's Terraform provider takes two inputs before it can manage Claude Tag, the beta for Claude in Slack that only Claude Enterprise organizations can use. The first is an Enterprise Admin API key, which the provider reads from the `ANTHROPIC_API_KEY` environment variable. The second is `organization_id`, set in the provider block to the ID of your Claude Enterprise organization. The prerequisites of the Claude Tag API apply as well and must be met first.